**Why local tools and claude.ai tell different stories**

A teammate files a ticket with Mei: "works in MCP Inspector or Claude Code CLI but not claude.ai." The MCP server for their real-estate listings sits behind a short branded domain that forwards to a CDN host, and claude.ai shows "Authorization with the MCP server failed."

A redirect to a different host explains this common report. Local clients such as MCP Inspector and the Claude Code CLI fail fast on a redirect, so the misconfiguration is visible immediately. claude.ai behaves differently: it follows the redirect, drops the `Authorization` header as standard HTTP client security behavior, and the failure surfaces later as an authorization error.

Mei should therefore check the registered URL for a `301`, `302`, `307`, or `308` response pointing at another host. If she finds one, the connector should be registered with the URL that the server actually listens on.